**Rebinding the `/effort` slider's keys**

To change which keys control the `/effort` slider in Claude Code, a user edits `keybindings.json`. The slider's arrow keys and its Tab key became rebindable in version 2.1.284, which introduced three keybinding actions for the purpose. The changelog names them as `effortSlider:decreaseEffort`, `increaseEffort` and `toggleUltracode`, the last referring to the Ultracode toggle that Tab switches in `/effort`.